**Q: Clinical notes can run long. How does the Prior Authorization Review skill decide what to pull out of them?**

The coverage policy sets the focus. The Intake & Assessment subskill of the Prior Authorization Review skill, in Anthropic's anthropics/healthcare repository, calls this "policy-aware extraction" and states the instruction as: "Focus clinical extraction on what policy criteria need." A coverage policy here is an LCD or NCD found through the CMS Coverage MCP connector, which also retrieves the policy's detailed coverage criteria. Claude is to direct its extraction of clinical data toward those criteria. The subskill maps the extracted data to the policy criteria, assesses medical necessity and generates its recommendation.